# Allow for all tasks and Microsoft 365 write tools

**Allow for all tasks** is an approval that a user can give in the Claude tab of Claude Desktop on third-party (3P). In version 20.12914.0 or later, giving it for a Microsoft 365 write tool also covers scheduled runs, the sessions that a scheduled task starts at its set times. That coverage doesn't apply if the administrator sets `mcpScheduledTaskApprovalLifetimeDays`, or sets `mcpPersistentAlwaysAllowEnabled` to `false`.